**Client-side timing in the Claude Cookbooks latency notebook's final run**

Network time is part of the seconds recorded for the final run of the Claude Cookbooks latency optimization notebook, because the client that ran the loop did the timing, from each request's start to its last event. That run also measured directly how long each model call took to reach its first text or tool call, saved as `call_first_visible_secs`, and recorded the first call's cache read as `first_cache_read`. These two fields, added to those of `sweep.jsonl`, make up a line of `race.jsonl`.